**How to bring up a Zoom Meeting SDK app on Windows, following the Zoom plugin's runbook**

These steps follow the Meeting SDK Windows 5-Minute Preflight Runbook, part of the partner-built Zoom plugin for Claude in Anthropic's knowledge-work-plugins repository.

**Gather the credentials.** You need the Meeting SDK app's Client ID and Secret, and a Meeting SDK signature/JWT that your backend generates. You also need the meeting identifiers, which are `meetingNumber` and the password. For flows in which a host starts the meeting, add a ZAK when one is needed.

**Run the lifecycle in this order.**

1. Initialize the SDK and register the event handlers.
2. Authenticate the SDK session or token.
3. Join or start the meeting or webinar, using credentials that fit the user's role.
4. Handle in-meeting events along with network and media state updates.

**Write the handlers with state in mind.** Tie each change in meeting or session state to the identity and role of the participant involved. Give reconnect transitions and waiting-room transitions their own explicit handling. Make callback, promise and event handlers idempotent, meaning that running one twice has the same effect as running it once, so that duplicate actions are avoided.

**Finish with the three quick probes.** First, check that initialization and authentication both succeed before the app attempts any join or start. Second, check that the join or start flow completes once on the target platform with no stale state. Third, check that the core media controls for audio, video and share respond to the expected events.